Four messages across three weeks is the default for contacting a cold prospect, while a warm lead or referral calls for three messages across two weeks. After a meeting, the default drops to two messages within 10 days, and winning back a customer who has gone quiet takes three messages spread over four weeks. These sequence defaults belong to outreach-composer, a skill in Anthropic's Small Business plugin, which keeps its scenario-by-scenario structure in the file `reference/sequence_patterns.md`.